`IMeetingChatController::SendChatMsgTo(IChatMsgInfo*)` sends a built chat message in the Zoom Windows Meeting SDK and returns an `SDKError`. The chat example in the partner-built Zoom plugin, part of Anthropic's knowledge-work-plugins repository, reads a result of `SDKERR_SUCCESS` as confirmation that the message was sent. In its send-to-everyone function, any other value is printed to `std::cerr` as a failure.

```cpp
SDKError err = g_chatController->SendChatMsgTo(msgInfo);
if (err == SDKERR_SUCCESS) {
    std::cout << "Message sent successfully" << std::endl;
} else {
    std::cerr << "Failed to send message: " << err << std::endl;
}
```